**`billing_policy` and billing error codes in Anthropic C# SDK 13.10.0**

`billing_policy` is a request parameter that the Anthropic C# SDK began to support, in beta, in version 13.10.0 (2026-11-17). Several error codes came with the same release: `contract_spend_limit_reached` on messages, `user_profile_billing_not_authorized`, and a set of codes for linked billing refusals. Version 13.10.0 also added webhook events that report the failure and the recovery of an external key.